It is budget season at a nonprofit that runs a grant-writing assistant on the Claude API. The treasurer needs one figure for the board: the highest amount the assistant's API usage could cost in a month. The developer opens the Console's Rate limits page and finds it is about per-minute traffic instead.

The figure the treasurer wants is a spend limit, which is the maximum monthly cost for API usage. It has its own place in the Claude Console, the Spend limits page:

https://platform.claude.com/spending/spend-limits

Spend limits belong to the nonprofit's usage tier, the level of limits that the Claude API assigns to an organization automatically. Because an organization can move to a higher tier over time, the developer should note the date beside the figure and look at the page again before next year's budget.